One use of Claude's web search tool equals one search. The number of results has no bearing on the count, so a search returning one result and a search returning many each register as a single use. Searches that end in an error are treated differently on the Claude API: they are not billed.